**Design note: tracking MCP elicitation state for Managed Agents sessions on Amazon Bedrock (beta)**

An `agent.mcp_elicitation` event waits for an answer, sent through Send Events as a `user.mcp_elicitation_response` event. An application that tracks these should keep three things apart: the consent, the answer it sent, and the answer that was applied.

**The consent.** Signing in at the link is only part of it. Afterward the browser returns to the application, and the application reports the return on an AWS-defined route, with the credentials of the person signed in to the application in that browser. Answering, interrupting, archiving or deleting neither disables the link nor takes back a consent, so none of them serves as a revocation step.

**The answer sent.** The event pairs `mcp_elicitation_id` (prefix `sevt_`, 1 to 128 characters) with a `response` object such as `{"type": "accept"}`, and the application sends it signed in as the session's creator. `accept` follows the reporting step or fits the other cases that `accept` lists, `decline` records a refusal, and `cancel` covers a person who left without choosing. An unknown id returns 400, with `mcp_elicitation_not_found` in `error.details.error_code` if the error has details.

**The answer applied.** Only the first answer counts. Amazon Bedrock can itself send `accept` as the person after the reporting step, and the application needs no coordination with it, because a second answer changes nothing. The HTTP status cannot reveal which answer won: on a session that accepts events, duplicates and answers arriving after the call has ended both receive 200.

State therefore comes from events. An event with the same `mcp_elicitation_id` in the session's event list, not a child thread's, gives the applied answer. Without one, the elicitation is pending only if the latest status event of a thread that is not `terminated` has the id in `stop_reason.event_ids`.